A project that moves between Google's two Claude offerings keeps the same list of models that take a thinking token budget. Claude Haiku 4.5 and Claude Opus 4.5 stay available, and Claude Sonnet 4.6 and Claude Opus 4.6 stay deprecated. The offerings are Claude Models on Google Cloud (Google managed) and Claude Models on Google Cloud (Anthropic managed). The budget belongs to extended thinking, the legacy Messages API setting `thinking.type: "enabled"` with `budget_tokens`, which Claude 4.7 and later models reject with a 400 error.